Deciding where to put the model, system prompt, tool list, MCP servers and skills is an early question in Claude Managed Agents. All five are set on the agent, the stored configuration that runs refer back to. A run, called a session, needs the ID of an existing agent, so no session can start until that agent has been made. The request that makes it is `POST /v1/agents`, and it takes `model`, `system`, `tools`, `mcp_servers` and `skills` as top-level fields.